**Passing user arguments to a plugin's scripts across several steps**

User-supplied positional arguments such as `$1` and `$2` can be passed to scripts inside a Claude Code plugin by writing them after a path built on `${CLAUDE_PLUGIN_ROOT}`, the plugin directory's absolute path:

```markdown
!`${CLAUDE_PLUGIN_ROOT}/bin/process.sh $1 $2`
```

An argument can also select a file. One command in the plugin-dev plugin's command-development reference, with `allowed-tools: Bash(*), Read`, uses `$1` to prepare, to pick a config and to execute:

```markdown
!`bash ${CLAUDE_PLUGIN_ROOT}/scripts/prepare.sh $1`
@${CLAUDE_PLUGIN_ROOT}/config/$1.json
!`${CLAUDE_PLUGIN_ROOT}/bin/execute $1`
```

That prepare, config and execute sequence is titled "Multi-Step Plugin Workflows".